**I'm new to Claude Pro and switched on usage credits just to try them. Am I stuck with them now, or can I turn them back off?**

You can turn them off whenever you like. Go to Settings > Usage in your Claude account (claude.ai/settings/usage), the same page where usage credits are enabled, and disable them there. This works on all the paid plans that offer usage credits: Pro, Max and Ultra. Usage credits are what let your requests continue at pay-as-you-go rates after you hit a plan limit, so once they're disabled you have access only to the usage included in your plan.